**Briefing: The On-Call Kit and Its Fictional Incident Thread INC-2038**

**What the kit is.** The On-Call Kit, published in the GitHub repository `anthropics/oncall-kit`, puts Claude in a team's incident channel. The README describes a loop: when an alert fires, Claude investigates and posts a first-pass diagnosis with a link behind every claim, a human decides what to do, and Claude then watches the fix land and writes down what was learned. The README marks the repository as a reference implementation that is not maintained and does not accept contributions.

**What the file is.** Among the repository's test fixtures is `test-fixtures/corpus/threads/INC-2038.md`, a short markdown document written to imitate an incident-channel thread. The words "FICTIONAL — test fixture" appear in its title line, next to the incident number and the date 2026-06-08.

**What the thread contains.** It opens with an alert-bot message, timestamped 08:31, saying that `deploy-lag` is firing. An engineer, Priya Shah, acknowledges it and then lists the investigation steps taken: error rate by release tag, a diff of the release against the previous one, and a check of canary results in the pipeline. A root cause follows ("deploy lag on staging branch overnight"), then a fix ("auto-recovered; noted"), and finally a resolution note marked `+11m`: "metrics back to baseline. resolving."

**How to treat it.** The alert, the diagnosis and the recovery in INC-2038 are invented test material, so none of them is a record of an incident at Anthropic or at any other company. Only the bot and the engineer speak in the thread; it contains no message from Claude.